Findings from later research on a participant's stored blood, tissue or other samples go back to that participant only when they are clinically actionable and IRB (institutional review board) approved. Participants also gain no financial benefit if the samples lead to commercial use. The coded or deidentified specimens may pass to other researchers, academic or commercial, for studies not yet defined, such as biomarker discovery or genetic/genomic research. These terms belong to Section 10.4 as outlined by the clinical-trial-protocol skill in the anthropics/healthcare GitHub repository from Anthropic.